**Q: I keep seeing "dynamic workflows" for Claude Managed Agents. Do I have to write the workflow code and host it somewhere?**

Neither job is yours. With dynamic workflows, part of multiagent orchestration (beta), the agent writes the workflow. It is a program that runs many agents in phases and combines what they produce. The server then executes that program in the background as a single workflow run, which you can follow.

The agents in the run come from one of two places. The workflow can define them itself, or it can pick them from a list that you give. Your part is configuration: whether the agent may use workflows, which agents are listed, and a system prompt that says when a run is appropriate.